**Q: Why would I archive a session and then sit for two minutes before deleting it? Feels redundant.**

The pause protects memory store changes. In self-hosted Claude Managed Agents, a session's sandbox might not have saved its latest memory changes when you delete the session, and anything unsaved can't be recovered afterward. Archiving first and waiting gives the sandbox time to save.

Whenever the session uses a memory store, point your client at your own server, wait until the session isn't `running`, and copy any `/workspace` files that you need, since archiving removes the volume. Then archive the session, wait 2 minutes, and delete it.